An IT administrator at a university research group turned on activity capture for the group's Claude organization last month. She now wonders whether some automated setup process could quietly switch it off again, and she has a calendar reminder to worry about it each week.

For that particular concern, the Claude API gives a clear rule: automated provisioning never disables an organization's compliance settings. Those settings include `state`, which reflects whether the Compliance API is enabled. Once she has enabled it, automated provisioning will not be what turns it off.

An explicit request can still disable it. A call to the beta endpoint `POST /v1/organizations/compliance_settings` with `state` set to `disabled` turns off the Compliance API and organization activity event capture, except for Access Transparency events. Her attention is better spent on scripts that send that value.